### An empty status bar in an untrusted folder

A correctly written status line script can still display nothing in Claude Code when the session runs in a folder that has not been trusted. Showing the custom bar means running a shell command, and Claude Code holds that command to the rule it uses for hooks defined in settings files. What unblocks `statusLine` is accepting the workspace trust dialog. Acceptance does not have to be for that exact folder, since trusting a parent directory also works when its trust extends down to the folder.